Claude Desktop is where you verify a skill or plugin after adding it in Claude for Government. Open the app as a member. If the install behavior is **Members choose**, the setting that offers a plugin for members to install themselves, first install the plugin that holds the skill. Next, give Claude a task that the skill should match, and confirm that Claude uses the skill.